# Four Mistaken Beliefs About Claude's Thinking and Tools

**"Claude needs interleaved thinking to chain tool calls."** On the Claude API, a chain of calls works whether or not interleaved thinking is in play. The feature alters the position of thinking blocks. It applies to server tools as well as client tools, and with server tools the blocks can sit between calls within one response.

**"Reasoning between calls could land in any block, on any model."** Several models always put it in thinking blocks:

- Claude Sonnet 5.6 and Claude Sonnet 5.5
- Claude Opus 5.6, Claude Opus 5.5, Claude Opus 5, Claude Opus 4.8, and Claude Opus 4.7
- Claude Mythos 5.2, Claude Mythos 5.1, Claude Mythos 5, and Claude Mythos Preview
- Claude Fable 5.2, Claude Fable 5.1, and Claude Fable 5

**"A forced tool call still comes with reasoning."** Setting `tool_choice` to `any` or `tool` forces a call. Adaptive thinking allows this, but the call is the first thing in the response and no thinking block accompanies it. Models that don't support forced tool use refuse it on every request.

**"A thinking block with no text can be thrown away."** It goes back, `signature` included. The request that returns a result holds three messages, with the assistant message unchanged in the middle:

```json
{
  "messages": [
    {"role": "user", "content": "What's the weather in Paris?"},
    {"role": "assistant", "content": [
      {"type": "thinking", "thinking": "", "signature": "EqMBCkYICxIM..."},
      {"type": "tool_use", "id": "toolu_01CswdEQBMshySk6Y9DFKrfq",
       "name": "get_weather", "input": {"location": "Paris"}}
    ]},
    {"role": "user", "content": [
      {"type": "tool_result",
       "tool_use_id": "toolu_01CswdEQBMshySk6Y9DFKrfq",
       "content": "20°C, sunny"}
    ]}
  ]
}
```

The `tool_use_id` in the last message repeats the `id` of the `tool_use` block.